Being able to track changes over time is the reason a company asks its foreign counsel to respond question by question, citing primary law, instead of supplying a reference table. Counsel is first told how many people will be hired, in which country, from what date and in which roles, along with the 12-month target headcount and the preferred structure: EOR (employer of record), entity or undecided, subject to counsel's own advice and to tax counsel. These elements open the briefing template in Step 4 of Anthropic's international-expansion skill, part of the employment-legal plugin.